The "Claude Sonnet 5.6 migration guide" and the "Claude Opus 5.6 migration guide" are two distinct documents on Claude Platform. The first covers moving from a previous Claude version to Claude Sonnet 5.6, and the second covers moving to Claude Opus 5.6. Both titles carry the version number 5.6, yet the models are not combined in one guide, so the model name decides which document to open.